# Decision guide: giving Claude Code bigger or less supervised work

**A large exploration would crowd your main conversation.** Delegate it to a subagent, an assistant that works in its own context window and reports a summary. Subagents also suit research that can run in parallel.

**Findings need to travel from one session to another.** A subagent can't carry them, because it remains inside the session that spawned it. Cross-session messaging is the feature for passing findings between separate sessions.

**You want Claude to plan a dynamic workflow for each substantive task in the session.** Turn on ultracode:

```
/effort ultracode
```

Expect requests to consume more tokens for as long as the setting is on.

**You want to use `/goal`, leave a run unattended, or rely on dynamic workflows.** Set up a verification loop first, since it is the prerequisite for all three. In a verification loop you hand Claude a check that it can run itself, for example a test suite, a build or a screenshot comparison. Claude keeps iterating until the check passes. It doesn't stop after one attempt or settle for output that only looks plausible. With no such check, the agent alone decides that the agent is finished.

| Need | Choose | Keep in mind |
| - | - | - |
| Keep primary context clean | Subagent | Confined to its session |
| Share findings across sessions | Cross-session messaging | Subagents don't do this |
| A planned workflow per substantive task | Ultracode | Higher token use |
| Unattended run or `/goal` | Verification loop first | Needs a runnable check |

Because ultracode plans dynamic workflows, the verification loop should be in place before you switch it on.